**What do `timeout_error`, `thread_limit_error`, and `unknown_error` mean on a workflow run?**

*Writing alert text for failed Claude Managed Agents runs, and I want to get these right.*

In Claude Managed Agents (beta), these are `error.type` values inside an `error` result on `workflow_run.status_ended`, the last event of a workflow run (an execution of a program the agent wrote to run many agents):

- `timeout_error`: the run reached its lifetime limit, which the agent can set.
- `thread_limit_error`: the run went over its limit on the agents that a workflow starts.
- `unknown_error`: the server couldn't continue the run, or the run went over one of the server's other limits on workflows.

A fourth type, `program_error`, means the workflow itself failed. Treat any unrecognized `error.type` as an error.